**Q: I assumed the skill in the freee plugin for Claude only documents accounting, HR and invoices. Am I wrong?**

It goes well beyond those three. The skill, named `freee-api-skill`, is part of the official freee plugin on the claude.com marketplace, and its description says that it provides detailed API references and usage guides for sixteen areas: accounting, HR and labor, invoicing, man-hour management, sales, IT management, fixed assets, receivables management, accounts, outsourcing (contractor) management, surveys, business opening, personnel evaluation, employee master, tax filing, and Sign (electronic contracts). The plugin's English summary names only freee Accounting, HR and Invoice before adding "other freee products", while the full list of areas appears in the skill's Japanese description.